Rather than add a dependency, the developer of a craft brewery's stock-tracking app had begun hand-writing HTTP requests from PHP so that Claude could work through supplier spreadsheets. The wrapper was growing faster than the feature.

Anthropic's PHP SDK already has bindings for Claude Managed Agents, reached through calls such as `$client->beta->agents->create` and `$client->beta->sessions->create`. It is installed with Composer, and the install command names two packages, the SDK itself and Guzzle:

```bash
composer require "anthropic-ai/sdk" "guzzlehttp/guzzle"
```

Once both are in the project, the entry point is the `Anthropic\Client` class:

```php
use Anthropic\Client;

$client = new Client();
```

The developer should also check which release Composer resolved. Anthropic's PHP examples for Managed Agents need SDK version 1.0.0 or later.